**I'm new to this and look after several organizations in our Claude for Government tenant. Is there one place where I can see usage and cost for them together?**

There is, if you are a tenant admin at an eligible customer. Tenant admins at eligible Claude for Government customers can see usage and estimated spend across their organizations on the Analytics page in the tenant admin portal. Two conditions apply to that view: it is for tenant admins, and the customer has to be eligible. The feature is in beta, as announced in Anthropic's Claude changelog on Dec 17, 2026. It is distinct from the Breakdown tab, also in beta, which is the view that Organization Owners use.